**I'm fairly new to contract review, and honestly, flagging every unclear clause sounds like it just makes extra work for the attorney. Why does Anthropic's ip-clause-review skill lean toward flagging?**

The ip-clause-review skill in the ip-legal plugin of claude-for-legal justifies this with an analogy about doors. Signing an agreement while its IP allocation is unresolved is, in the skill's words, a "one-way door": the error shows up later, in diligence, financing, or litigation. Flagging an ambiguous clause that turns out to be fine is a "two-way door." The point of the comparison is that the two mistakes are unequal. A needless flag can be walked back once an attorney looks at it, whereas a wrong allocation in a signed contract cannot easily be undone.